Anthropic's 3-statement-model skill, part of the model-builder plugin in anthropics/financial-services, includes a retained earnings (RE) roll-forward among its Balance Sheet quality checks. After populating a template, Claude is to confirm that Retained Earnings rolls forward correctly according to this formula: Prior RE + Net Income - Dividends +/- Adjustments = Ending RE. The check sits in Step 4, Quality Checks by Sheet.